The kube-apiserver flag `--service-account-issuer` has to be set on a cluster that will use Workload Identity Federation (WIF) with the Claude API. Most distributions configure it by default, and `https://kubernetes.default.svc.cluster.local` is the typical value on kubeadm. A platform team can confirm it for developers who lack direct access to the API server configuration. The person doing the setup also needs Claude Console permission, in their Anthropic organization, to create service accounts, federation issuers and federation rules.